**We're pinned to an older `anthropic-java`. Are newer beta headers off limits?**

*Upgrades take us weeks to approve. `AnthropicBeta` looks like an enum, so I figure we're limited to whatever constants shipped in our version.*

It looks like an enum, but it is open. In the Anthropic Java SDK, enum-like classes such as `AnthropicBeta` and `Model` are not closed Java `enum` types. Each has an `of(String)` factory method that takes any string, so a beta header or a model released after your SDK version is still usable:

```java
import com.anthropic.models.beta.AnthropicBeta;
import com.anthropic.models.messages.Model;

AnthropicBeta beta = AnthropicBeta.of("some-new-beta-2026-01-01");
Model model = Model.of("some-new-model");
```

Both strings here are placeholders for the real names. Treat `of(...)` mainly as a bridge until an SDK release includes the value, and prefer the typed constants when they exist.